**Capping monthly spend on Claude's pull request fixes**

A monthly limit on what Claude spends committing fixes to pull requests exists only after an Owner of the Claude organization sets one. The place to do it is **Organization settings > Usage** on claude.ai, under **Services**, in the row labeled **PR Steward**. Until then, PR Steward carries no spend limit of its own. In the setup order, this step directly follows enabling the feature for the organization with the Claude Ship page's **Steward** switch and the **Turn on** confirmation.